IDC's content marketing team built an assistant in Claude that drafts much of its marketing content, according to Anthropic's October 28, 2026 article about IDC Research (IDC). The assistant optimizes the content for search and AI answer engines (SEO/AEO) and checks it against buyer personas and IDC's own research. From there, the team edits, proofs and publishes the work.